**Referencing an uploaded file in a message without opting into a beta**

Starting August 19, 2026, a Messages API request on the Claude API could point to an uploaded file with no beta header for files, and direct calls to `/v1/files` could omit it too. Older code was not broken; a `/v1/files` call that carried `files-api-2025-04-14` went on succeeding, though its responses stayed in the earlier format. The reason was that the Files API had left beta that day.